A subscription box company's backend answers revenue lookups with the data, a note reading "figures refreshed today" and a small chart image. That breaks the rules once Claude starts making the lookups from a script.

Scripted lookups are programmatic tool calls: Claude's code in a code execution container (tool version `code_execution_20260120` or later, on a supporting model such as `claude-opus-5-5`) waits for your results. While such calls are pending, the Claude API requires a `user` message holding only `tool_result` blocks:

```json
{
  "role": "user",
  "content": [
    {
      "type": "tool_result",
      "tool_use_id": "toolu_01",
      "content": "[{\"customer_id\": \"C1\", \"revenue\": 45000}]"
    }
  ]
}
```

A `{"type": "text", ...}` block beside the results is invalid, even placed last, so the note must go. The chart must go too: each result's `content` has to be a string or `text` blocks, and image, document and other block types are rejected.